An infrastructure engineer spent an hour in Claude Code chasing a deployment fix that turned out to be a dead end. She wants to back up and try again, but that hour revealed several useful details that she doesn't want to lose or retype from memory.

Claude Code can write those lessons down for her. Using "summarize from here" or the `/rewind` slash command, she can have Claude summarize its learnings and create a handoff message. Rewinding jumps back to a previous message and drops what came after it from the context, so a handoff message is a way to carry the lessons along.

Anthropic's April 15, 2026 session management guide likens the handoff to a message sent to the previous iteration of Claude from its future self, one that tried something and found that it didn't work.